Outbound traffic from a pharmacy-shelf inventory app passes through two gateways before it reaches Claude. The developer's logs show that every request left with a store label, but nobody knows what was still attached at the far end.

The label is a user profile ID, which attributes a request to one end customer. On the Claude API and on Claude Models on Google Cloud (Anthropic managed), a usage report measures what Anthropic received. The developer calls the usage endpoint of the Usage and Cost Analytics API with these settings:

- `group_by[]=user_profile_id`
- `limit=1000`
- no `time_bucket_width`
- a short, recent range, such as one day

The Usage and Cost Analytics API is in beta and has its own beta header and credentials to send. In the report, the row whose `user_profile_id` is `null` covers usage that named no user profile.